# Troubleshooting: a script's call starts late or times out

**Applies to:** Claude Managed Agents sessions with async tools (beta, header `managed-agents-2026-04-01`), where the agent starts scripts and the scripts make tool calls.

## Symptom: calls expected to overlap ran one after another

Calls are allowed to run at the same time, even when they change the same files, but the API never guarantees that a given pair overlaps. Check these causes of delay:

- **Other calls.** The server can hold a call while others run or wait on you.
- **Agent activity.** A call can also be held while the agent responds, lists the thread's scripts, or ends one of them.
- **Unread output.** Scripts can be paused while the agent has a lot of output that it hasn't read.
- **Rate limit.** At a rate limit on your organization's sessions, the server retries the call later, and the thread does nothing else until then.
- **Shared shell.** In a cloud environment, a thread's scripts all use the thread's shell. A `bash` call can be delayed until the running one ends, whichever script made it.

## Symptom: a later `bash` call ran first

In a cloud environment, a call awaiting your confirmation doesn't hold the shell, so later calls can pass it. In a self-hosted sandbox, several `bash` calls can be open together, and the worker determines which shell runs each.

## Symptom: a call timed out

Calls made from scripts keep their time limits:

| Call | Limit |
| --- | --- |
| `bash` | About 5 minutes |
| MCP tool | About 4 minutes (about 5 if the MCP server keeps streaming its response) |
| Other tools run by `EnvironmentWorker` or the session tool runner | 325 seconds in the latest SDK version |
| Custom tool answered by your code without either helper | No limit of its own |